`zoom-mcp` is the route that the Zoom plugin's Recording & Transcription guide recommends when an AI agent retrieves meeting summaries or transcripts through tool discovery. The guide, part of a partner-built Claude plugin in Anthropic's `knowledge-work-plugins` repository, assigns a different route to deterministic archival pipelines. For those, its advice is to "keep REST API + webhooks as the primary route."